**Anatomy of the Haiku coding block**

Anthropic's alternative system prompt for Claude Haiku 4.5 executors is one self-contained text for the advisor tool, the beta feature in which an executor model consults a stronger advisor model. On the Messages API (header `advisor-tool-2026-03-01`) the tool itself is declared like this in Python:

```python
tools = [
    {
        "type": "advisor_20260301",
        "name": "advisor",
        "model": "claude-opus-5-6",
    }
]
```

The block substitutes for the standard timing and advice blocks when the Haiku executor handles predominantly coding or write tasks. Its parts, in order, show why the standard pair is no longer needed beside it.

1. **Mechanics.** `advisor()` takes no parameters, and the history is forwarded automatically.
2. **Timing.** Orient first, by finding files or fetching a source, then call before writing, adopting an interpretation or relying on an assumption. The first call is described as the most valuable, coming "before the approach crystallizes."
3. **Weighing advice.** The executor adapts when a followed step fails in practice or when primary-source evidence contradicts a particular claim. A self-test that passes shows only that the test misses what the advisor was examining.
4. **Conflicts.** When data already retrieved disagrees with the advisor's direction, the executor raises the clash in one more call and does not switch silently. The advisor may have undervalued evidence it saw, and a reconcile call is cheaper than pursuing the wrong branch.
5. **Judgment without files.** For design, architecture and risk questions, where the reply would be analysis or a recommendation with no other tool calls, the advisor is consulted first, as a second opinion is worth most there. The corresponding Opus checkpoint text adds an exception for simple factual lookups and arithmetic, which this block lacks.
6. **Hard rule.** An advisor call must precede the first `write_file`, `edit_file` or state-changing bash call.